**I saw something called Workiom in the Claude plugin marketplace. What is it for?**

Workiom is a plugin listed at claude.com/marketplace/plugins/workiom, and its purpose is building and publishing Workiom vibe apps. The listing describes a vibe app as a self-contained page that runs inside a Workiom workspace. Once it is running there, the page can both read from and write to the workspace's lists. It does this using the viewer's own session, meaning the session of whoever has the page open. The marketplace page offers an "Add to Claude" button for the plugin.